The Breakout Rooms reference in the Zoom plugin for Claude (`partner-built/zoom-plugin` in Anthropic's knowledge-work-plugins repository) rates breakout room support platform by platform. It marks five Zoom SDKs as Full. The Web SDK offers a complete API, the iOS and Android SDKs provide Creator and Admin helpers, and the Windows and macOS SDKs expose a Controller interface. The Linux SDK is rated Limited, with basic functionality only. Breakout rooms are the smaller groups into which a host can split meeting participants.